A small badge beside an entry in the Claude Console still reads **Needs certificate**, although the developer of a moving company's quote bot has finished all his `openssl` commands. The files exist on his VM, but Anthropic has not been given the CA yet.

In the manual Docker Compose flow for MCP tunnels on Claude Platform (research preview), the CA is registered by hand. Open the tunnel detail page, scroll to **Certificates**, and click **Add certificate**. One option is **Choose file**, which accepts `.pem`, `.crt` and `.cer` files, so `data/ca.crt` uploads as it is. The other is to print the certificate and paste the text:

```bash
cat data/ca.crt
```

After a certificate is registered, the badge next to the tunnel's name disappears. Anthropic verifies the proxy's inner TLS handshake against this CA.